Pick the name with care, because a Claude Enterprise MCP tunnel keeps the name it was created with. Creation is a task for an Owner or Primary Owner. The engineer who deploys the tunnel stack then receives from them a **Domain** in the form `abc123.tunnel.anthropic.com` and a **Tunnel ID** carrying the `tnl_` prefix. The button that begins all this is **Create tunnel**, at **Organization settings > Tunnels** in claude.ai, reachable at https://claude.ai/admin-settings/tunnels.